Mei is building an internal dashboard and wants it to show the result right after an administrator saves a new set of accepted network addresses. She needs to know what comes back from the save.

A successful call to the Claude API's Replace IP Allowlist endpoint, `POST /v1/organizations/ip_allowlist`, returns a `BetaIPAllowlist` object, the organization's IP allowlist. An example 200 response:

```json
{
  "enforcement": {
    "admin_access": {
      "type": "any_address"
    },
    "type": "enabled"
  },
  "ip_ranges": [
    "192.0.2.0/24",
    "2001:db8::/48"
  ],
  "ip_ranges_version": "308c1d686d21b8f5ba8ad995ce27a5c68ffb2278b0979e6446406b4fdb02a5ae",
  "type": "ip_allowlist"
}
```

Mei can display `ip_ranges`, which come back in normalized form, and keep `ip_ranges_version` for a later replace based on this one. The `enforcement` object is reported, but this call does not turn enforcement on or off. The IP Allowlist API is in beta for Claude Enterprise and Claude Console organizations and requires the header `anthropic-beta: admin-ip-allowlist-2026-10-22`.